**Plugin installation settings in the Claude API**

An organization-owned Plugin has installation settings, and those settings say which members the Plugin is for. The Claude API manages them through a group of beta endpoints called Installation Settings, which share the base path `/v1/organizations/plugins/{plugin_id}/installation_settings`. The group covers three operations: listing a Plugin's settings, setting one, and removing one. Each request concerns one Plugin, the one named by `{plugin_id}` in the path.

Reading comes through List Plugin Installation Settings, a `GET` request to the base path itself:

```
GET /v1/organizations/plugins/{plugin_id}/installation_settings
```

It lists the Plugin's installation settings in a fixed order, with the most recently created setting first. The ordering is by creation, so the first setting in the list is the newest one and older settings follow it.

Writing comes through Set Plugin Installation Setting, a `POST` request whose path adds a `{target}` segment:

```
POST /v1/organizations/plugins/{plugin_id}/installation_settings/{target}
```

This endpoint does two jobs. It sets an installation setting, and it also changes one, so both actions use the same method and the same path. A setting written this way has one of two scopes: the whole organization, or one RBAC Group. A single call addresses either the organization as a whole or one such group.

The read path and the write path therefore differ in breadth. The list call takes no `{target}` and covers the Plugin's installation settings together, while the set call deals with one setting for one scope.